**`latency_s` in a latency hill-climb**

`latency_s` is the field in each eval result row that records timing for one task. When hill-climbing a Claude-powered app for latency (changing it and rerunning a fixed eval), the field should hold the task's value on the wait metric chosen for the work. If the metric is time to finish, record the whole task's seconds. If it is a first-token metric, record the value from the task's first call.